**Gateway sign-in and policy delivery in Claude Code**

A Claude apps gateway sign-in brings the gateway's policies to every Claude Code session that uses it. These policies are the managed settings defined in the `managed` section of `gateway.yaml`. Interactive sessions receive them, and so do non-interactive `claude -p` runs and Agent SDK sessions. A signed-in session also depends on the gateway being available when it starts: if the gateway is unreachable at startup, the session exits with an error.